Lars follows both the main stream and each child thread's stream in his inventory agent's console. Warehouse managers complain that the same sign-in prompt pops up twice, and his code sends two replies.

The duplication is by design in Claude Managed Agents on Amazon Bedrock (beta API). An `agent.mcp_elicitation` event tells the application that an MCP server needs a person to act before a tool call can finish. When a child thread makes that call, the event has two copies, one in the child's stream and one in the primary thread's stream. Both carry the same `id`, so Lars should deduplicate on `id` and answer once.

The copies differ in `session_thread_id`. Only the primary stream's copy names the child thread. The field is null on the child's own stream, and it is also null when the primary thread itself made the call.